A ferry operator merged two routes, so its timetable agent's note needs both a new file name and new text. The developer plans one request for the name and a second for the wording.

One request is enough. The note is a memory, a single text file in a Claude Managed Agents memory store, and `client.beta.memory_stores.memories.update` accepts three kinds of change: `content` alone, `path` alone, or both together. The memory is selected by its `mem_...` ID. This Python SDK call makes both edits:

```python
client.beta.memory_stores.memories.update(
    mem.id,
    memory_store_id=store.id,
    path="/routes/harbor_loop.md",
    content="Harbor Loop replaces the East and West routes.",
)
```

Dropping `path` from the call gives a text-only edit, and dropping `content` gives a plain rename. A new path that another memory occupies returns `409 memory_path_conflict_error`. Memory stores are in public beta; the SDK sends the `agent-memory-2026-07-22` header itself.